The `<success_criteria>` element of `prompts/BUILD_PLAN_TEMPLATE.md`, a file in Anthropic's GitHub repository anthropics/riv2025-long-horizon-coding-agent-demo, asks the author of a project's BUILD_PLAN.md to define what "done" looks like. It lists five dimensions: functionality (which features must work), user experience (responsiveness, transitions, feedback), technical quality (TypeScript strict mode, no console errors, tests pass), visual design (adherence to the aesthetic guidelines) and build (a clean build with no warnings). The repository was built for the AWS re:Invent 2025 demo and is now archived and no longer maintained.